**Readiness checklist: four gates before accepting Enterprise Frontier Safeguards terms**

Work through these gates before anyone accepts the terms for Enterprise Frontier Safeguards (EFS), a beta feature of Claude Platform that is set up in the Claude Console.

**Gate 1: the right role.** Setup needs someone with the Organization Admin role in the Claude Console, and that person accepts the terms on the organization's behalf. Acceptance also gives Organization Admins the ability to turn off Anthropic Human Review. Check first whether your Anthropic account team has already granted access, because in that case there is nothing to accept.

**Gate 2: eligibility.** Anthropic must have approved the organization. If it hasn't, apply before going further. An organization with HIPAA readiness turned on is excluded. EFS is limited to your organization's internal use unless Anthropic approves your company to offer it to customers.

**Gate 3: other access programs.** Some Anthropic access programs can't be used together with EFS. List the programs that each of your organizations uses and give the list to your account team or Anthropic support. The Cyber Verification Program is compatible with EFS.

**Gate 4: program commitments.** The Verification Portal (portal.anthropic.com) can ask you to confirm the following before acceptance:

- You respond to Anthropic's alerts within 48 hours and report back within 7 days.
- You use phishing-resistant multi-factor authentication.
- For **Internal use**, where only your team uses Claude, you separate traffic with workspaces within 2 weeks.
- For **Customer use**, where people outside your business use your product or service, you separate traffic with user profiles before serving customers.

If the scope of a commitment is unclear, ask your account team or support before you accept.